List Connector RBAC Roles, from the Claude Connectors API (beta, Claude Enterprise organizations only), can be called with curl as shown below. `$CONNECTOR_ID` holds the Connector's `mcpsrv_`-prefixed ID, and the three headers give the API version, the required beta flag and the key as a bearer token.

```bash
curl https://api.anthropic.com/v1/organizations/connectors/$CONNECTOR_ID/rbac_roles \
    -H 'anthropic-version: 2026-10-21' \
    -H 'anthropic-beta: ce-connectors-2026-09-16' \
    -H "Authorization: Bearer $ANTHROPIC_API_KEY"
```